Why can't a Claude message thread simply carry on after its summary arrives? Earlier turns cannot be replaced in an append-only thread, and the API keeps neither the summary response nor that request's messages, so its `id` yields a 404 on a continue request. Starting a new thread from the summary is the remedy, though with async tools it can't take later results from a call still in progress. These rules govern threshold compaction (beta `compact-2026-01-12`) on the Claude API, Claude Platform on AWS, and Claude in Microsoft Foundry.